**What's the default for Claude mobile app access?**

Organizations start at No restriction, with one exception. An organization that enables HIPAA for the first time starting December 2 starts at Block all mobile apps instead. Both values are options of the Mobile app restriction setting, which Owners on Claude Team and Enterprise plans use to control whether members reach their organization from the Claude mobile apps. The exception depends on both conditions, a first-time HIPAA enablement and the December 2 start. The setting's third option, Block unmanaged apps, is not a starting value in either case.